**Q: Bare minimum for an MCPB v0.4 manifest?**

Six top-level fields are required in the manifest of an MCPB bundle, which packages a local stdio MCP server with its runtime. `manifest_version` is the schema version and is set to `"0.4"`. `name` is a unique package identifier in lowercase with hyphens. `version` is your own package's semver version, not the schema's. `description` is a one-line summary shown in the marketplace. `author` has the shape `{name, email?, url?}`, so only the name is needed. `server` holds the entry point and launch configuration.

```json
{
  "manifest_version": "0.4",
  "name": "hello",
  "version": "0.1.0",
  "description": "Minimal MCPB server.",
  "author": { "name": "Your Name" },
  "server": {
    "type": "node",
    "entry_point": "server/index.js",
    "mcp_config": {
      "command": "node",
      "args": ["${__dirname}/server/index.js"]
    }
  }
}
```